**Launched Claude Science, nothing showed up. Now what?**

It depends on your platform. This applies to the old Claude Science desktop app, which has closed (Claude Science is now in Claude) but may still be installed on your computer.

On macOS, if nothing opened, click **Claude Science** in the Dock or open it from the **Applications** folder.

On Linux, the app opens in a browser tab, and `claude-science serve` prints a local URL at launch. If no tab appeared, copy that printed URL into a browser on the same machine. When you need a fresh URL, print one with:

```bash
claude-science url
```

The app is a local application with no public URL, so there's no website to visit instead.